Each row in Tomás's spreadsheet of secondhand bicycles holds a web link to a photo, not the photo itself. He has been right-clicking and saving each one to his desktop before sending it to Claude from a script.

That manual saving step isn't needed. The Claude Cookbook image tutorial of March 3, 2024 handles a picture known only by its URL by downloading it in Python with `httpx`, base64-encoding the response body, and sending it to the Claude API in the same image block used for local files:

```python
import base64
import httpx

image_response = httpx.get(IMAGE_URL, follow_redirects=True)
image_response.raise_for_status()
IMAGE_DATA = base64.b64encode(image_response.content).decode("utf-8")

image_block = {
    "type": "image",
    "source": {"type": "base64", "media_type": "image/jpeg", "data": IMAGE_DATA},
}
```

Here `IMAGE_URL` is the link from his sheet and points to a JPEG. The `raise_for_status()` call stops the script on a failed download. The block then joins a text instruction in the user message's `content` list.